The Idira Secure Workload Access (SWA) Agent socket is where a token provider, a function passed to the Anthropic SDK, fetches a workload's JWT-SVID. That short-lived JWT is what Workload Identity Federation exchanges for an Anthropic access token. Any process able to fetch the workload's JWT-SVID can therefore call the Claude API as that workload, so the set of processes that can reach the socket should be limited.